Finding out where Claude Fable 5.2 stepped aside and a backup such as Claude Opus 4.8 continued means looking through `response.content` after a Claude API call made with the beta `fallbacks` parameter. Every model that ran and declined leaves one block whose `type` is `"fallback"`. In Python, `block.from_.model` (underscore included) is the decliner and `block.to.model` is the successor:

```python
switches = [
    (block.from_.model, block.to.model)
    for block in response.content
    if block.type == "fallback"
]
```

On a sticky turn this list stays empty, since such turns include no block of that type.